**`browser_toolset_20260801`: platform and model both decide support**

`browser_toolset_20260801` declares the browser use tool, which lets Claude navigate and act on webpages in a browser that your application runs. Support is limited to select models, and each platform has its own list, so a model that has the tool on one platform may lack it on another. The tool is offered through the Messages API, as one entry with no `name` in `tools`:

```json
{ "type": "browser_toolset_20260801" }
```

Claude Managed Agents does not offer it.